# Access to AI development: the problem ChatAndBuild set out to solve

Anthropic's case study of ChatAndBuild opens its account with three barriers that existed before Claude. Traditional platforms demanded extensive coding knowledge, which limited AI creation to technical specialists. People who did not speak English met inconsistent language support. And users who had invested time in building AI expertise lost everything when they switched platforms, because they had no ownership of their digital intelligence; the case study calls this a rental economy.

ChatAndBuild's product is a no-code app development platform powered by AI. Everyday people, PE teachers and entrepreneurs among them, use natural language to produce sophisticated AI applications without prior coding experience.

Christel Buchanan, the company's Founder and CEO, said, "We faced three seemingly impossible challenges." The first concerned language and skill: how a grandmother in rural Thailand could build sophisticated AI applications in her native language with the same power as a Stanford CS graduate. The second concerned the agents themselves, which were meant to learn, remember and grow more valuable over time instead of merely responding. The third concerned scale: supporting millions of cognitive assets while maintaining safety and performance.

The company tested every major AI model before choosing Claude, according to the case study, which does not name the Claude version involved. Buchanan described the result this way: "While other models struggled with multilingual consistency or generated brittle code, Claude delivered production-quality applications from natural language across 40+ languages." That comparison is her own assessment of the company's evaluation.